**Briefing: the Zoom Tasks reference in the Zoom plugin**

Anthropic's knowledge-work-plugins repository on GitHub includes a partner-built Zoom plugin, a Claude plugin for planning, building and debugging Zoom integrations. Its rest-api skill contains a reference file, `skills/rest-api/references/tasks.md`, which calls itself the authoritative endpoint inventory for Zoom Tasks.

**Where its contents come from.** The file mirrors the OpenAPI document that Zoom's API Hub publishes for the Tasks product area. The HTTP methods and paths it lists were generated from the `paths` object of that document. The canonical OpenAPI JSON is at https://developers.zoom.us/api-hub/tasks/methods/endpoints.json.

**Where requests go.** The listed paths are relative to the base URL `https://api.zoom.us/v2`. Authentication details are kept in a neighbouring file, `authentication.md`.

**How much it covers.** The inventory holds 14 endpoint operations, spread over 8 path templates and grouped under 4 tags. A tag is the label that groups related operations, and a path template is a path that may contain placeholders such as `{taskId}`.

| Tag | Operations |
|---|---|
| Assignee | 3 |
| Collaborator | 3 |
| Comment | 3 |
| Tasks | 5 |

**What it is for.** The file directs readers to use it for endpoint discovery and inventory, which means finding out which operations exist and how their paths are spelled. The rest-api skill's `examples/` directory has a different job: it supplies orchestration patterns. The reference warns that those examples are not the canonical place to take path names from.